**Q: Checking my mental model after writing a few skills: with the exclamation-mark-and-backticks syntax, Claude sees the command's output and not the command. True?**

True. The feature is called dynamic context injection, and the skills reference in the claude-code-setup plugin for Claude Code describes the order this way: "The command output replaces the placeholder before Claude sees the skill content." Consider this line in a SKILL.md file:

```yaml
- Branch: !`git branch --show-current`
```

The exclamation mark and the backticked command together form the placeholder. Before the skill runs, that placeholder is swapped for whatever `git branch --show-current` printed. By the time Claude reads the line, the current branch name follows "Branch:" and the command text is gone. Each such placeholder in a skill is replaced in the same way.